**Asana and the Human-Agent Team**

Asana is an agentic work management platform, and the Claude Marketplace lists it as powered by Claude. Its listing calls it "the operating system for human-agent teams," meaning teams in which people and AI agents share the same work. Enterprises, the listing says, use Asana to run critical work across three kinds of participants: people, AI agents, and business systems. That work extends from plan to outcome.

Three ideas in the listing explain how such a team operates.

The first is reasoning. Asana's agents are called AI Teammates, and Claude powers them. The stated purpose is to let agents reason through multi-step work inside a team's workflows.

The second is context. Everything in Asana runs on the Asana Work Graph, according to the listing. An agent therefore begins its work with the team's goals, projects, and history.

The third is the division of labor, which Asana calls human-agent handoffs. Work passes in both directions. Agents do the work, and a decision that needs judgment is sent to the person who owns that decision. In the other direction, once people finish a step, agents pick up the next one.

Each idea answers a different question about an agent in Asana. Claude is what powers it, the Work Graph is why it starts with the team's context, and handoffs describe how work moves between it and the people on the team.